Suppose a person starts adding your connector in Claude, then starts again in a second tab. To keep the two attempts apart, your authorization server files each validated authorization request from Claude in the browser session, together with the time, under a new random value, and carries the value in its pages. Claude's request gets no special treatment during validation. In the beta flow for signing up with Claude from a connector, this is the "Save Claude's request" step.